**Left arrow won't close the diff view anymore**

*Muscle memory has me pressing ← to back out of the diff and background tasks views in Claude Code, and nothing happens. Also, the old "claude command missing or broken" message stopped showing at launch. Is my install glitching?*

Neither is a glitch; both were intentional changes in Claude Code 2.1.203 (July 7, 2026). The left arrow stopped closing three detail views: background tasks, diff and workflow. Press Esc to close them. As for the warnings, they were taken out of startup and relocated, so a quiet launch doesn't tell you the problem is gone. Run `/doctor` or `/status` to see any "claude command missing or broken" warnings.